**Who is litigation-legal meant for? I don't do litigation work.**

The litigation-legal plugin in Anthropic's claude-for-legal repository describes itself, in the preamble of its `/cold-start-interview` setup skill, as being "for people who work litigation — managing a portfolio of matters in-house, drafting briefs and doing discovery at a firm, or both as a solo practitioner." If none of those three situations fits you, the same preamble points you to a different command:

```
/legal-builder-hub:related-skills-surfacer
```

The preamble offers it right after the description, with the words "Not your area?", so you see it before choosing between quick and full setup.